Someone who invokes the Claude Security plugin's ci-review skill in a Claude Code session with no probe file gets a single line back: the command is meant for the plugin's GitHub Action, and `/claude-security` should be typed to scan there. The skill depends on that file for its settings. From it come the effort tier (`effort`), `change_scan_effort` (where `high` equals a typed `--change-scan-effort high`), `reports`, `branch_scan`, `pull_request.merge_base`, `fixes_only`, `suggest_patches` and `previous_findings`. The skill reads it as its first step, at the path `.git/claude-security-probe.json`.